**Finding trust and safety information for Claude Code**

A person who uses or evaluates Claude Code and wants to read more about trust and safety has two Anthropic sites to consult. One of the pair lives on its own subdomain, `trust.anthropic.com`. Entering `https://trust.anthropic.com` in a browser opens the Anthropic Trust Center. Its companion resource for the same subject is Anthropic's Transparency Hub.